A Claude API refusal, the response returned with `stop_reason: "refusal"` when a safety classifier declines a request, can cost money. A refusal can end the response before any output or partway through it. One that lands partway through is billed. For refusals that come before any output, billing depends on the refusal category: some categories are billed at that point too.